**Two of our pipelines edit the Claude IP allowlist, and now and then one fails with a conflict. What's going on?**

Check `error.details.error_code`, because the Admin API's IP allowlist endpoint (beta, `admin-ip-allowlist-2026-10-22`) returns 409 for two reasons.

`ip_allowlist_version_mismatch` means the `ip_ranges_version` you sent doesn't match the stored list, which can happen when the other pipeline wrote after your read. Nothing is saved. Fetch the list again, apply your change to the fresh copy, and send it with the version from that read.

`ip_allowlist_busy` means some other change to the organization was underway. Give it a few seconds and send the same request again.